**Flat mechanism count, different score**

An agent produces its artifact just as often as it did last round, yet the eval score for the Claude-powered app has changed. The edit aimed at that mechanism is unlikely to deserve credit or blame, because the behavior it targeted held steady. More probably the movement is random variation or a quirk of the harness that runs the cases. The `/claude-api hillclimb` workflow calls for finding out which one before adding further edits, and the column that exposes the mismatch is the mechanism's engagement rate.